**No need to hold back a finished job in these two cases**

An earlier background call has just completed, and the application is about to answer newer tool calls on the Claude Messages API. In two situations the completed output can ride along in the same `user` message. One is answering a call made by Claude's code under programmatic tool calling, which gets a final result. The other is answering the `tool_use` blocks of a response that stopped with `tool_use` while a server tool or MCP connector call is pending. In both, the message holds only `tool_result` blocks. Async tools call the added block a late result.